**Will serialized messages differ after upgrading to Go SDK v2 or Java SDK v3? (Claude API)**

A test that compares request bodies as raw strings could show one difference caused by the new message types: key order inside a beta system message. Java v3 puts `role` first and `content` after it there, and Go v2 also orders that message's keys differently than v1 did. Every other message serializes to the JSON it produced before. The source of the reordering is the split of `MessageParam` and `BetaMessageParam` into per-role types.